Yuki is running a workshop on agent infrastructure and wants attendees to arrive with their laptops ready to run the Modal demo from the anthropics/claude-quickstarts repository, which starts a Modal Sandbox for each managed-agent session. She drafts a checklist.

The demo needs Python 3.12. It needs Modal installed and set up, with two commands:

```sh
pip install modal
modal setup
```

It also needs the `ant` CLI at version 2.0 or later, which creates the demo's agent and environment and starts test sessions, and `jq`, which reads resource IDs out of the JSON lockfile. For Anthropic authentication, attendees either run `ant auth login` once or export `ANTHROPIC_API_KEY` in their shell; one of the two is enough.